**Q: My sales director keeps mentioning "Salesforce in Claude." Is that a new Anthropic app or something?**

It isn't a standalone app. Salesforce in Claude is a plugin, and Salesforce built it. Its job is to bring your organization's Salesforce data and workflows into Claude, so people can work with their Salesforce information from inside Claude.

The plugin is in beta. It's offered on all paid Claude plans, but only to organizations that Salesforce approves through its beta sign-up. Admins have to enable the plugin and connect Salesforce for the organization before members can turn it on, so if you don't see it yet, ask whoever administers Salesforce and Claude at your company.